**What am I supposed to put in `workspace_id` when the Anthropic Terraform provider targets Claude Managed Agents on Amazon Bedrock? I keep hunting for an Anthropic workspace ID.**

You're looking for the wrong kind of object. For Claude Managed Agents on Amazon Bedrock, the provider block's `workspace_id` names an Amazon Bedrock project, so identify that project in the argument.

The resource types on this platform are Bedrock-specific as well. There are three, and you can use their data sources too:

* `anthropic_beta_bedrock_agent` for an agent
* `anthropic_beta_bedrock_memory_store` for a memory store
* `anthropic_beta_bedrock_memory` for a single memory

The `beta_` part of each name means that the type calls a beta API.